**Q: Vendor invoice arrives by email. What does the Small Business plugin do with it?**

In Anthropic's Small Business plugin, the inbox-manager skill, which triages email, hands it to another skill called `ap-processor`. The same route applies to a vendor bill, a statement, and a receipt that is over the owner's threshold. Once `ap-processor` has the item, it extracts the line items, codes them, stages the entry, and proposes a payment run. That payment run needs its own separate approval, so handing off the invoice does not get it paid. The inbox-manager skill also lists the handoff in the owner's digest so the invoice doesn't look lost.